**Code review: message handling in a remote-session host (Claude Agent SDK for TypeScript)**

The submitted change, where `ui` and `log` are the application's own helpers and `q` is the session's `Query` object:

```ts
async function onResult(result, q) {
  ui.showIdle();
  log(result.first_content_frame_ms.toFixed(0));
  ui.setMeter(await q.getContextUsage());
}
```

**Line 2.** A result does not always mean that the session is idle. Version 0.3.243 added an optional `queued_turn_count` to result messages, giving the number of queued user sends still pending when the result was produced. If it is above zero, another turn and another result will follow, so the idle state should wait.

**Line 3.** Version 0.3.260 added `first_content_frame_ms`, `first_stream_post_ms`, `first_stream_post_ack_ms` and `first_stream_post_wall_ms` for remote-session latency breakdowns. All four are optional, and they were added to the success result message. This handler also receives error results, so the call needs a guard. Please log the other three fields as well when they are present.

**Line 4.** `getContextUsage()` defaults to `detail: 'full'`. Version 0.3.257 added the `detail` option, and `'summary'` answers from the last response's usage and local estimates, without per-category token-count API calls. A meter that refreshes after every result fits `'summary'`:

```ts
ui.setMeter(await q.getContextUsage({ detail: 'summary' }));
```

**A note for the follow-up PDF viewer.** Do not wait for a separate `user` message after a Read tool call on a PDF. Version 0.3.243 moved the `document` block inside the `tool_result` content. For reads that use `pages`, the page `image` blocks arrive there too.